A startup's two founders split the work: Lena sells, preparing for calls from HubSpot records and Fireflies notes, while Sam runs product, sorting feedback in Linear and Notion. Each planned to wire up Claude Cowork tool by tool.

Anthropic publishes a ready-made plugin, a bundle of connectors and skills, for each of their roles. The Sales plugin suits Lena: it pairs HubSpot, Close, Clay, ZoomInfo and Fireflies (plus Slack) with skills for account research, call prep, pipeline reviews and competitive battle cards. The Product plugin suits Sam: it pairs Atlassian (Jira and Confluence), Linear, Notion and Slack with skills for feedback clustering, PRD writing, sprint updates and competitive teardowns. Both include competitor work, battle cards in Sales and teardowns in Product, and both connect to Slack.